# Design note: image source for a product catalog pipeline on the Claude API

**Context.** A nightly job sends product photos to Claude through message batches on the Claude API. An `image` content block can take one of three sources here: embedded base64 data, a `url`, or a `file_id` from a Files API upload.

**Decision.** Upload each photo with the Files API and reference it by `file_id`.

**Independence from an admin setting.** URL sources rely on **Allow images and PDFs by URL**, found on the Claude Console's **Capabilities** page. It is enabled by default, but an organization admin can disable it, and a change may need up to an hour to take hold. When it is disabled, each batch request with a `url` image or PDF comes back `errored`, and a direct Messages API call fails with `organization_media_urls_disabled`. Base64 and `file_id` sources are unaffected. The setting is distinct from those for web search, web fetch and the MCP connector, and it is offered only on the Claude API, Claude Platform on AWS, and Claude Models on Google Cloud (Anthropic managed).

**Request size.** The image cap per request is 600, or 100 for models with a 200k-token context window (claude.ai allows 20 per turn). The Claude API's 128 MB request limit can arrive sooner, and `file_id` references keep payloads small. Requests above 20 images face a lower per-image dimension limit, so the job groups photos 20 at a time.

**Cleanup.** Photos of discontinued products can be deleted from the Files API. Images sent any other way cannot be deleted. Anthropic does not train models on uploaded images.

**Portability cost.** Amazon Bedrock and Claude Models on Google Cloud (Google managed) accept only base64, so moving there would require a different source.